Downloaded Parquet files are treated as in-memory files in the Claude Cookbook's Python notebook on Claude and MongoDB (March 6, 2024). Only a response with status code 200 (OK) is read; otherwise a failure message appears showing the file's URL and the code received. Authorization travels in a `Bearer` header built from the Hugging Face token. The fetch is done by `requests.get`, and the read combines `BytesIO` with pandas' `pd.read_parquet`:

```python
response = requests.get(
    parquet_file_url,
    headers={"Authorization": f"Bearer {hf_token}"},
    timeout=60,
)
if response.status_code == 200:
    df = pd.read_parquet(BytesIO(response.content))
```